Claude Managed Agents, in beta under the header `managed-agents-2026-04-01`, has `limited` cloud sandboxes from which some Claude API calls fail. The error is a 400, 403 or 404. Which one comes back depends on two things: what the call does, and whether the key belongs to the session's organization or to another organization. A few errors already apply, and the others reach sandboxes in stages from December 14, 2026. The documented list of failing calls is not exhaustive, so the API can also reject a call that is missing from it.